# Briefing: Anthropic's Advice on Picking an Agent Workflow Pattern

**The document.** "Common workflow patterns for AI agents—and when to use them" appeared on March 5, 2026, as an Anthropic article under the Claude Platform product. It is practical guidance on structuring agent tasks, covering three workflow patterns with the tradeoffs and benefits of each. A workflow, in this sense, is a defined execution path within which AI agents do their work.

**The finding.** Anthropic said that it had worked with dozens of teams building AI agents and that, in production, three patterns cover the vast majority of use cases. They are sequential (tasks in a fixed order), parallel (independent tasks run at the same time), and evaluator-optimizer (one agent generates, another evaluates, and the output is refined in a loop).

**The warning.** Each pattern solves a different problem, and Anthropic cautioned that the wrong choice is paid for in latency, tokens, or reliability.

**The rule.** Begin with the simplest pattern that solves the problem, which makes sequential the default. Parallel becomes appropriate when two things hold together: latency is the bottleneck and the tasks are independent. Evaluator-optimizer loops should be added only when the improvement in quality can be measured.

**Why the loop carries a condition.** According to Anthropic, the evaluator-optimizer pattern addresses cases where first-draft quality isn't good enough. Technical documentation, customer communications, and code generation against specific standards are the uses it lists. Structured feedback loops can produce better outputs, but the pattern multiplies token usage and adds iteration time.